**Five mistaken beliefs about `ant auth login --profile admin --admin`**

This `ant` CLI command signs a person in to a Claude Console organization with the `org:admin` scope, under a separate profile named `admin`.

**"Any member of the organization can run it."** Signing in with `org:admin` requires the admin role. The power it brings is wide: an ordinary sign-in is confined to one workspace, while this one can make changes throughout the organization.

**"The `--admin` flag swaps out my usual scopes."** The flag is additive. The sign-in asks for the scopes it normally requests, plus `org:admin`.

**"A separate profile means my other terminals are untouched."** The sign-in turns `admin` into the CLI's active profile, and other shells share that setting. Clients in those shells that follow the active profile, the `ant` CLI among them, can act as an admin until you switch back.

**"Switching back removes the admin credential."** Reactivating your earlier profile changes only which profile is active, and the `admin` credential remains on disk. When you don't expect to use it for your next admin session, log that profile out by name, which revokes its tokens on the server and deletes the credential:

```bash
ant profile activate default   # if default was active before the sign-in
ant auth logout --profile admin
```

**"`ant auth logout --all` is the same cleanup with less typing."** That command revokes the tokens on the server and removes every profile and credential. It is the step for someone who has no profile other than the one used for the admin sign-in, and it prevents that profile from remaining active.